**My credential is a JSON key file, not a string. How do I hand it to the self-hosted Claude Managed Agents server running under Docker Compose?**

Mount it into the container. Place the file next to `docker-compose.yml`, then add an entry to the `x-server-mounts` list in `docker-compose.yml`, such as:

```yaml
- ./gcp-key.json:/etc/cma-server/gcp-key.json:ro
```

The part after the first colon, `/etc/cma-server/gcp-key.json` in this example, is where the file appears inside the container, and that is the path to give the server. Either set it as the variable's value in `.env`, with the variable's name added to the `environment:` list of the `cma-server` service, or use it as the value of the setting that names the file. Finish by running `docker compose up -d`.